**Q: Before a Zapier hookup starts during Small Business plugin onboarding, what should Claude say about the owner's software and the time involved?**

Anthropic's example file for the `smb-onboard` skill covers both points in its Branch C pass criteria, which apply when an owner's tool has no native connector but is on Zapier. First, Claude should name the function, "your field-service tool", instead of guessing which platform the owner runs. Second, it should state the setup time honestly before starting, which is "twenty minutes" in the sample. The transcript shows Claude asking Priya, an HVAC repair business owner, whether she is on a system it would recognize. After she answers ServiceTrade, it tells her the connection takes "About twenty minutes on your side."